Three plans, Pro, Max, and Ultra, gained general availability of a way for Model Context Protocol (MCP) servers to stop mid-call and request input from the user with a form or a link. The availability extended to two products, Claude and Claude Code, on the condition that the server involved supports the feature. Anthropic announced this in a Claude changelog entry, and the feature is called MCP elicitation.